**Q: Quick rundown, please: what can I filter on when listing cloud sessions in the Claude Compliance API?**

`GET /v1/compliance/apps/sessions/remote`, which lists remote (cloud) sessions for Claude Enterprise organizations, can be narrowed three ways:

- **Organization:** `organization_ids[]` takes up to 500 values. Without it, the list spans every claude.ai organization your key can read.
- **Owning user:** `user_ids[]` takes 1–10 values. Setting it excludes all agent-owned sessions.
- **Creation time:** `created_at` accepts the range operators `gte`, `gt`, `lt` and `lte` with RFC 3339 timestamps, as in `created_at.gte=2026-06-01T00:00:00Z`.

You can't filter by `scheduled_task_id`, the field that identifies the Cowork scheduled task whose run started a session. Coverage of some products on these endpoints is in beta.